**`preferredNotifChannel` set to `"terminal_bell"` in Claude Code**

`preferredNotifChannel` is a Claude Code setting. With the value `"terminal_bell"`, Claude Code rings a terminal bell when Claude is waiting on you, outside screen reader mode. The bell is similar to the one that screen reader mode, the opt-in plain-text interface, rings when Claude Code needs your attention.

```json
{
  "preferredNotifChannel": "terminal_bell"
}
```